A podcast-production agent downloads clips from many websites and uploads finished episodes with a publishing key. The developer wants that key sent to the publishing service and nowhere else.

In Claude Managed Agents (beta), each environment variable credential in a vault has its own `networking` setting (`Networking` in C# and Go). The developer sets it to `limited` and names the exact hosts the key is for. Left `unrestricted`, the real secret is swapped into requests to any host the environment lets the sandbox reach.

Responses arrive in the sandbox unredacted, so the list should avoid wildcards, shared-hosting domains and hosts that echo request headers. Listing a host on the credential does not open it. The environment must allow that host too, which in a `limited` cloud environment means adding it to `allowed_hosts`. Self-hosted sandboxes do not support this credential type.